Learners on a language school's website enter their embedded classes without trouble, but teachers who try to open a class from the browser get a numbered error about a bad parameter. The school's web developer is puzzled that only one group is affected.

The Zoom Meeting SDK error 4003 Invalid Parameter is common on Web "start" flows, where a host starts the meeting. The Meeting SDK Signature Playbook in the partner-built Zoom plugin for Claude attributes it to a role mismatch or missing host requirements, and notes that host start flows often need a ZAK. Two checks follow for the developer. The teachers' signatures should have `role` set to `1` (start as host) and not `0` (join as attendee). The start flow should also meet the host requirements, which often means supplying the ZAK.